A tool call in a Claude Managed Agents session can stop and wait for the application's decision. That occurs when the permission policy is `always_ask`, or when it is `auto` and no determination was reached. PHP code using the SDK's beta event stream detects the pause by looking at both `agent.tool_use` and `agent.mcp_tool_use` events and checking whether `$event->evaluatedPermission` equals `'ask'`.

```php
$isToolCall = in_array($event->type, ['agent.tool_use', 'agent.mcp_tool_use'], true);
$isPaused = $isToolCall && $event->evaluatedPermission === 'ask';
```